A hospital gift shop's web team has a test dashboard for its Claude ticket sorter with a dozen empty columns and no data behind any of them. The developer needs to choose a starting point.

Anthropic's example evaluation for ticket routing, written for Claude Haiku 5.5 (`claude-haiku-5-5`), measures two key metrics: accuracy and cost per classification. Accuracy comes from comparing the intent that Claude predicts, meaning the category label, with the actual intent of each test case. Cost is calculated from the token usage that the Claude API returns for each call, read in Python as `message.usage`.

Neither number exists without test cases, and the example assumes that these have already been developed. The team therefore prepares labeled tickets first and fills two columns. Those two metrics are the example's choice, and Claude might need to be assessed on other axes as well, depending on which factors are important to the shop.